**Q: My best sellers by revenue aren't my most profitable items. Doesn't the content-strategy skill just rank everything by revenue?**

It doesn't. In Anthropic's Small Business plugin, the content-strategy skill has Claude ask you before any analysis: "How do you want me to measure 'top performers'?" You can choose total revenue, profit margin, sales velocity (how fast items are selling), or a combination of these. In your case, profit margin or a blend would be available as the ranking. Claude also asks whether you have seasonality patterns in mind. If you do, it asks you to describe them and captures what you know. If you don't, it uses industry benchmarks for your business's category instead.